The `managed` role in Claude Enterprise gives a member permissions from the custom roles attached to their groups. For that reason, an Admin API key that assigns it needs `write:rbac_groups` as well as `write:members`. It is one of just two roles the API can assign, the other being `user`, and the limit applies both on invite creation and on role updates. In Python:

```python
import anthropic

client = anthropic.Anthropic()
user = client.organization.users.update("user_01AbCdEfGhIjKlMnOpQrSt", role="managed")
```